# Worked example: testing the Canopy board

This walkthrough follows two acceptance scenarios for Canopy, the JIRA-like project management app specified in `prompts/canopy/BUILD_PLAN.md` of the archived repository anthropics/riv2025-long-horizon-coding-agent-demo. Scenario 3 exercises the Kanban board as it starts out, and scenario 7 changes its columns.

**Starting state.** The tester opens a project with an active sprint and goes to the Board view. Four columns are expected: To Do, In Progress, In Review and Done.

**Creating and moving an issue.** The + in a column header creates an issue directly from the board. Dragging it from To Do to In Progress should animate smoothly, and the new status has to survive a page refresh.

**Exceeding a limit.** A WIP (work in progress) limit is a number set on a column. The tester sets a limit of 2 on In Progress and adds a third issue, at which point a WIP limit warning must appear.

**Swimlanes.** With swimlanes by Assignee enabled, issues are grouped by the person assigned. Dragging an issue into a different swimlane assigns it to that user. Disabling swimlanes brings back the flat view.

**Adding a column.** Scenario 7 begins under Project Settings > Workflow, where the tester adds "QA Testing" between In Review and Done with a WIP limit of 3. The column must appear on the board, and an issue dragged into it must have its status updated correctly.

**Renaming and deleting.** Clicking the column header edits the name inline, and the tester renames it to "QA". Before deleting the column, the tester moves its issues to Done, then confirms that the column is gone from the board.